**Q: How does the Commit Commands plugin figure out what to put in a commit message? Our team has its own habits and I'd like to know what it looks at.**

Two inputs are named in the plugin's Claude marketplace listing. First, Commit Commands automatically analyzes your changes, both the staged ones (already marked for the next commit) and the unstaged ones (edited but not yet marked). Second, it bases its commit messages on the repository's recent commit history. The listing describes this as "smart commit message generation based on recent commit history", and it says the AI-generated messages match the repository's existing style conventions.